A sales manager using Common Room may want to separate looking into prospects from acting on them. The manager-report skill in the partner-built Common Room plugin (anthropics/knowledge-work-plugins) has a metric for each. Viewing a contact, opening their profile, copying their email or phone, or emailing them counts toward `contactsResearched`. Messaging a record, sending it somewhere, changing its segment status or completing a task for it counts toward `recordsActioned`. The allowed groupings are the same for both: `rep`, `team`, `segment`, or pairs of those dimensions.